**I suspect staging traffic is eating our production workspace's Claude API limit. How do I confirm it?** *Someone may have pasted the wrong credential into the staging environment.*

Send a request from staging and read the `anthropic-workspace-id` header on the response. Its value is the ID of the workspace that the request's API key or access token resolved to, and that is the workspace the request counted against.

Compare the ID with your production workspace's ID. A match means the staging credential resolves to production, and its calls count there. The check works the same whether the environment authenticates with an API key or an access token. Logging this header next to the `anthropic-ratelimit-*` values lets you attribute rate limit readings to a workspace later.